**The legal-builder-hub interview just records whatever statute number or deadline I give it, doesn't it? It's my profile, after all.**

Not quite. The cold-start-interview skill of the `legal-builder-hub` plugin tells Claude to sanity-check legal facts you state, where it can, before writing them into the configuration. This covers rule citations, statute numbers, case names, deadlines, thresholds, jurisdictions and registration numbers. If your statement conflicts with Claude's understanding or with something you pasted, Claude is to raise it for you to confirm: "You said the threshold is X; my understanding is Y — can you confirm which goes in the profile? `[premise flagged — verify]`" The skill's reason is that a wrong fact written into CLAUDE.md, the plugin's configuration file, propagates into every future output.